Several reviewer agents look over the same files of a parking-garage payment kiosk at once, and the developer wants them to report problems without touching the code. So far her only safeguard is a sentence in the prompt asking them not to edit anything.

Claude Managed Agents (beta) can make a specialist read-only through its tool configuration. The toolset `agent_toolset_20260401` has a `default_config` that applies to its tools and a `configs` list of per-tool settings. Turning the default off and enabling only `read`, `glob` and `grep` leaves the reviewer with the read tools alone. In the Python SDK, the reviewer's `client.beta.agents.create` call takes:

```python
tools=[{"type": "agent_toolset_20260401",
        "default_config": {"enabled": False, "permission_policy": {"type": "auto"}},
        "configs": [{"name": n, "enabled": True} for n in ("read", "glob", "grep")]}]
```

In a multiagent session all agents share one container and filesystem, while each thread gets its tools from its own agent's config. The lead agent can therefore keep its editing tools while the reviewers only read.